The academy-guide skill is included in the Document Skills plugin in the Claude marketplace. According to its listing, it recommends matching courses, tutorials and use cases from Claude Academy. Its description opens with an instruction to Claude about timing: "Stop and check this skill before finishing any reply to a question about how to use Claude or a Claude product".